**I want one of my batched requests to answer like a science teacher. Do I pass the system prompt to the batch `create` call, or where does it belong?**

Put it on the individual request. With the Message Batches API, a system prompt is the `system` field inside that request's `params`, next to `model`, `max_tokens` and `messages`. Using the Anthropic Python SDK:

```python
batch_requests = [
    {
        "custom_id": "system-prompt",
        "params": {
            "model": "claude-sonnet-5-5",
            "max_tokens": 1024,
            "system": "You are a helpful science teacher.",
            "messages": [{"role": "user", "content": "Explain gravity to a 5-year-old."}],
        },
    },
]
response = client.beta.messages.batches.create(requests=batch_requests)
```

Other requests in the same batch can leave `system` out entirely.